A ski-rental chain wants its gear-fitting assistant to remember returning customers' boot sizes, and the agent runs on a Linux box in the main shop. The developer has sketched a folder tree with one subfolder per set of notes and is about to script all of it.

With memory stores in Claude Managed Agents (beta), most of that tree is unnecessary. A memory store holds the lasting copy of an agent's memories, and on a self-hosted environment your worker process downloads each store into the sandbox. The host needs one directory ready beforehand: the parent, `/mnt/memory`, writable by the user the worker runs as.

Everything one level down belongs to the worker. It creates a store's directory when it claims a session and removes it afterward. A store directory made by hand, even an empty one, causes the worker to fail the work item.